**Q: My script captures stdout from an `ant` CLI call and searches it for error text, but it never finds any when the Claude API call fails. What am I missing?**

You're reading the wrong stream. When the API returns an error, the `ant` CLI sends the whole error report to stderr. It first prints the method, the URL, and the response status, and then the response body. The command also exits with code 1, so a script can detect the failure from the exit code and read stderr for the details. For an agent ID that doesn't exist, the method, URL, and status appear like this, ahead of the body:

```text
GET "https://api.anthropic.com/v1/agents/agent_011CZZVDfwpymJkThABEftc3": 404 Not Found
```